# Message Batches API usage controls: rate limits and the spend limit

The Message Batches API, which processes Claude Messages requests asynchronously, interacts with two kinds of limit. Its rate limits apply to HTTP requests made to the Batches API and also to the number of requests inside a batch that are waiting to be processed. The spend limit configured for a Workspace in the Claude Console is the other, and batches might go slightly over it because of high throughput and concurrent processing.